**My Compliance API error handler switches on `error.type`. Why do all the 503s from local sessions look identical?**

They share a type. The Compliance API's local session endpoints, which cover sessions run on users' machines, can return a 503 `overloaded_error` with any of four messages. Matching on status and type is the usual rule, but this is one of the few cases where only the message text separates the conditions:

- "The local-sessions index is temporarily unavailable": listings are briefly down.
- "Captured content is temporarily unavailable": transcript content can't be returned.
- "cannot currently evaluate retention overrides": a retention or data-handling setting hasn't been evaluated yet.
- "The tags of one or more sessions can't be read right now": session tags are unreadable.

Branch on the message, because the handling differs between conditions.